**Q: For GitHub Actions I was going to enter our repository's web address as the federation issuer. That identifies us, right?**

No. The issuer URL in Workload Identity Federation must be the exact `iss` claim value found in the provider's JWTs, for example:

```text
https://token.actions.githubusercontent.com
```

A federation issuer (`fdis_...`) identifies the OIDC identity provider. Registering it tells Anthropic that JWTs signed by that provider may assert workload identity for your organization. Narrowing access to particular workloads is the job of a federation rule's match conditions.

Plan on one issuer for each environment, which is the typical layout. GitHub Actions, a production EKS cluster, and a staging cluster would be three separate issuers.